**I'm new to the Claude Tag API. To add one plugin to a Bundle, I just POST that plugin's ID and it gets appended, correct?**

No, `plugin_ids` replaces the whole list. In the beta Claude Tag API, a Bundle's Plugins are read and replaced on one path:

```
GET  /v1/organizations/claude_tag/bundles/{bundle_id}/plugins
POST /v1/organizations/claude_tag/bundles/{bundle_id}/plugins
```

The `GET` returns the identifiers of the Plugins the Bundle holds. To add one, send those identifiers along with the new one in `plugin_ids`. Null or an empty list clears the Bundle's Plugins, and leaving `plugin_ids` out changes nothing. Every Plugin that the update adds must be available to the organization, though a Plugin the Bundle already holds can always be kept.